"The one-liner research agent," "The chief of staff agent," and "The observability agent" are three Claude Agent SDK recipes in the Claude Cookbook, written by Rodrigo Olivares and Jiri De Jonghe and dated September 2025. The first builds an agent for autonomous research using the Claude Code SDK with WebSearch. The second builds multi-agent systems with subagents, hooks, output styles, and plan mode. The third connects agents to external systems via MCP (Model Context Protocol) servers for GitHub monitoring and CI workflows.